Halfway through a batch of two hundred requests, the network dropped on Adaeze's maintenance job. She builds internal tools for a hospitality company, and the job was hiding old memory-cleanup runs from a list. She doesn't know which requests went through, and she is wondering whether to write bookkeeping code before running it again.

She doesn't need it for this case. The job uses Archive a Dream, `POST /v1/dreams/{dream_id}/archive`, in the Claude API's Dreams API (research preview). A dream is an asynchronous job that reorganizes a memory store. When the endpoint is called on a dream that is already archived, it returns that dream unchanged.

Adaeze can rerun the full batch: dreams archived in the first pass come back as they are, and the remaining `completed`, `failed`, or `canceled` ones get archived. Any dream still `pending` or `running` returns a 400 error until it is canceled.